# Worked Example: Annotating a bioRxiv Paper with the PDF Viewer Plugin

A researcher wants to highlight and comment on a bioRxiv paper, and she plans to use the PDF Viewer plugin (`pdf-viewer`) from Anthropic's knowledge-work-plugins GitHub repository. Before starting, she compares her laptop with what the plugin expects.

Her first question is which software does the work. Viewing and annotation are handled by `@modelcontextprotocol/server-pdf`, an MCP server, meaning a program that gives Claude tools over the Model Context Protocol. It runs through `npx`, a runner for Node.js packages, and communicates over local stdio, or standard input and output. The package is auto-installed, so installing it by hand is not on her list.

She then checks the runtime. Suppose that her laptop has Node.js 16. That version falls short, because the plugin's minimum is Node.js 18. After she upgrades to version 18 or a later release, the requirement is met.

The location of the paper matters too. It sits on bioRxiv and not on her disk, which makes it a remote PDF. The plugin requires internet access for remote PDFs, and papers on arXiv fall under the same condition. She connects the laptop to the internet.

Credentials are her last concern, and there is nothing to prepare, since the server works without API keys or authentication.

With those checks done, she uses two commands:

```
/pdf-viewer:open
/pdf-viewer:annotate
```

The first shows the paper in the interactive viewer. The second goes through the document, proposing and applying markup for her to review. She downloads the annotated copy from the viewer toolbar.